Finance asks the developer of a warranty-claims portal what Claude Haiku 5.5 will cost. Customers submit a description and a large photo, and the developer plans to reuse last quarter's Claude Haiku 4.5 token totals for the forecast.

Those totals would be too low, for three reasons. The same text yields approximately 30 percent more tokens on Claude Haiku 5.5, depending on content. Requests that leave out the `thinking` parameter run with adaptive thinking. Large images count as more visual tokens: a 2,000 by 1,500 pixel photo costs about 2.5 times as many as on Claude Haiku 4.5.

The developer should run the prompts through token counting with `model` set to `claude-haiku-5-5`, then recompute costs with Claude Haiku 5.5's prices, including its higher prices for long prompts. The `max_tokens` output limit needs a second look too, because a value tuned for Claude Haiku 4.5 might cut off equivalent output.